**Got a `deployment_run.*` webhook. How do I look up the run it refers to?**

*My handler receives these events from Claude Managed Agents, and I want the full run record. Which field holds the ID, and where do I send it?*

Read `data.deployment_run_id` from the webhook event, then pass it to GetDeploymentRun:

```
GET /v1/deployment_runs/{deployment_run_id}
```

That endpoint in Claude Managed Agents (beta, `anthropic-beta: managed-agents-2026-04-01`) retrieves a single run by ID. A deployment run is the record written for one trigger attempt of a scheduled deployment, and its ID starts with `drun_`. The record carries either the `session_id` that the attempt created or an `error.type`. For SDK users, the call is `client.beta.deployment_runs.retrieve` in Python and `client.beta.deploymentRuns.retrieve` in TypeScript.